# Code review: layout of an MCP `ext-<area>` repository

A contributor proposes this tree for a repository of official Model Context Protocol (MCP) extensions. The repository and extension names are illustrative, and the review applies SEP-3392 (Extension Lifecycle, created 2026-09-25).

```
ext-example-beta/
  alpha-feature.md
  specification/
    experimental/
      steering.md
    beta/
      steering.md
      promoted-to-core.md
  schemas/
```

**Repository name.** Drop the `-beta` suffix. An official extension lives in an `ext-<area>` repository whose name shows no stage and stays the same when a stage changes. One repository MAY group related extensions, and they MAY be at different stages.

**`alpha-feature.md` at the root.** This is an extension specification, so it MUST sit at `specification/<stage>/<name>`. The `<stage>` part is `experimental`, `beta` or `stable`, and `<name>` can be either a file or a directory.

**`steering.md` in two places.** An extension MUST NOT appear under more than one stage directory. Keep the copy in the directory that matches its real stage, because that directory is the only required marker of the stage.

**`promoted-to-core.md`.** This extension has already been promoted to the core specification, so it belongs in `specification/archived/`, the directory for extensions that were promoted or have ended.

**`schemas/`.** The location is fine. Schemas, SDK packages, examples and other supporting files MAY live elsewhere in the repository. Any schema that belongs to a single extension SHOULD say which one.

If both `steering` and `alpha-feature` are Experimental, the corrected tree is:

```
ext-example/
  specification/
    experimental/
      alpha-feature.md
      steering.md
    archived/
      promoted-to-core.md
  schemas/
```